**Q: How long is the window on a fallback credit token? A human reviews our refusals before we retry, which takes about 15 minutes.**

The window is 5 minutes, so a 15-minute review will miss it. Fallback credit is a beta feature of Claude Platform (`fallback-credit-2026-07-01`) in which a refusal can include a token for a retry on a fallback model to redeem. Once more than 5 minutes have passed, a retry carrying that token gets a 400 `invalid_request_error`:

```text
fallback_credit_token: has expired; retry without it
```

You can still retry the request after the review, but send it without the token. To redeem the credit, the retry has to go out inside the 5 minutes.